"This add-in can't use your organization's Bedrock base URL" and "This add-in can't use your organization's inference provider" are two messages in the Claude for Microsoft 365 add-in about the connection saved in the Enterprise Admin Console. The first means that the connection has a custom Bedrock base URL. The second means that the connection uses Bedrock Mantle. The add-in supports neither configuration on the Connection page under Desktop 3P.